The **Artifacts** page in Claude Desktop for Claude for Government is one starting point for a new design or slide deck. Click **Artifacts** in the sidebar, look under **Make something new**, and click the **Design** or **Slides** card. A blank design or deck opens beside a message box, where you tell Claude what to make. You see a card only for each type your administrators turned on. Design and Slides are in beta and require Claude Desktop 6.6395.0 or later.